**Separate permission for memory history?**

*Is there some extra permission for looking at old versions of a memory, or does read access cover it? Using Claude Models on Google Cloud (Anthropic managed).*

Nothing extra is needed. A single permission, `memoryStores.get`, authorizes reading the store, the memories inside it, and the version history:

```
GET /v1/memory_stores/{memory_store_id}
GET /v1/memory_stores/{memory_store_id}/memories
GET /v1/memory_stores/{memory_store_id}/memories/{memory_id}
GET /v1/memory_stores/{memory_store_id}/memory_versions
GET /v1/memory_stores/{memory_store_id}/memory_versions/{memory_version_id}
```

All three predefined roles include it. Anyone granted `roles/claude.viewer` can therefore read individual memories and their version history, just as holders of `roles/claude.user` and `roles/claude.admin` can.